**Q: Extra tabs for big software projects in project-artifact: which ones, and are they required?**

The project-artifact skill offers three for heavyweight software projects. **Architecture** covers protos, topology and a file-by-file view, with trust boundaries called out as boundaries. **Findings & fixes** lists review or adversarial findings as `# · bug · fix`, with old rounds placed in `<details>`. **Rollout & rollback** holds the gate ramp, metrics and thresholds, rollback steps, a "goes wrong at 50%" runbook, and what "done" looks like. None of the three is mandatory. The skill's general rule applies: a tab is added only when there is real content for it.